On Monday, a museum volunteer corrected an AI model: the gallery is called the East Hall, not the East Wing. On Thursday she opened a brand-new conversation, asked for a tour script, and found no trace of Monday's correction. She thought she had trained it.

She hadn't. As the Working Memory lesson of Claude Academy's AI Capabilities and Limitations course explains, an AI model doesn't learn from a user's corrections. It responds only to what is currently in its context window, the fixed-size workspace that it can attend to. Without a feature that carries context over, a new conversation starts from zero, whatever was taught earlier. The volunteer can state the correct name again at the start of each conversation. If her tool has memory or project features, she can set one up with the gallery names instead.